The Claude Tag admin page, found under Organization settings › Products, is one of the places to configure Claude's work in Slack. It controls access, custom instructions, the default model and where Claude Tag may operate, per scope (the organization-wide Slack page, a workspace or a single channel). It also controls each channel's `How Claude participates` choice. An Owner changes it, and on Enterprise a Claude Tag admin can manage most of it.